**Q: What values can `resolution` take under `findings` in Claude Approvals? Can I block people from closing findings altogether?**

In `.claude/approvals.yml`, findings are review threads that a classifier reports, and `resolution` says who may close them. It takes one of four values:

- A people list, meaning a list that names accounts, applied to every classifier's findings. `resolution: humans` lets people with write access close them, the author included.
- A map of classifier names to lists, giving each classifier its own list.
- A list of sets, each `{ if, from }`.
- `nobody`.

For your second question, `nobody` means a person's resolve alone leaves the finding open, though a classifier can still close its own findings. When you do list people, keep the lists short, since they can pass a failed review by closing findings with nothing fixed.